`CMA_MAIL__RECIPIENTS` is the environment variable that corresponds to `mail.recipients` on a self-hosted Claude Managed Agents server. This required setting is the list of addresses that get every alert, and each address must be written with no display name. Every email goes to all the addresses, and each recipient sees the others. In the settings file, where Docker Compose and Kubernetes deployments keep it, the value is a YAML list:

```yaml
mail:
  host: smtp.example.com
  from: cma-server@example.com
  recipients:
    - alerts@example.com
    - oncall@example.com
```